One `AskUserQuestion` call carries all the restriction questions in `/claude-api latency-optimize`, the workflow for speeding up Claude API tasks. It follows the findings in the first reply and is made only once. The call holds up to four multiple-choice questions, covering cost per task, quality drop, latency metric and which requests to target. Their wording and options are used as written, and the first option of each is labelled "(Default)". Questions that the request already answers, or that the code settles beyond doubt, are left out.